`headersHelperArgs` is a string array in a Claude Desktop on 3P `managedMcpServers` entry. Each item is one argument, passed in order to the headers helper script named in `headersHelper`. When it is unset, the script runs with no arguments.

```json
"headersHelper": "/usr/local/bin/mcp-headers",
"headersHelperArgs": ["tickets", "prod"]
```

An argument cannot be empty, and it cannot contain a double quote, a percent sign or a control character. Keep secrets out of the arguments, since they are visible in the app log and to other processes on the device.